**Comparison: four statistical standards in one analysis plan**

The statistical plan written by the clinical-trial-protocol skill in Anthropic's life-sciences repository does not apply one testing rule everywhere. Four of its subsections treat p-values and multiplicity (the issue raised by running many tests) differently.

| Subsection | Testing rule |
|---|---|
| 9.4.5 Baseline | No tests between arms, no p-values |
| 9.4.6 Interim efficacy | Overall alpha held at 0.05 |
| 9.4.7 Subgroups | Interaction P < 0.10 is suggestive |
| 9.4.9 Exploratory | Not powered, no multiplicity adjustment |

Baseline comparisons are purely descriptive. The skill's rationale is that randomization ensures balance, which makes hypothesis testing at baseline inappropriate.

Planned interim analyses are adjusted. Efficacy looks use a group sequential design with O'Brien-Fleming or Lan-DeMets alpha spending, futility is judged by conditional power against a threshold such as 20%, and the Data and Safety Monitoring Board reviews unblinded safety data without a formal boundary. P-values and confidence intervals account for multiple looks, and estimates are corrected for early stopping bias if applicable.

Subgroup tests use the model `Outcome = Treatment + Subgroup + Treatment×Subgroup + [Covariates]`. Low power is the reason the threshold is relaxed from 0.05 to 0.10. Forest plots set each subgroup's mean difference, odds ratio or hazard ratio, with its 95% confidence interval, beside the overall effect.

Exploratory analyses exist to generate hypotheses for future studies. Their results, from biomarker correlations to growth curve analyses, are read with caution and with the risk of false positives acknowledged.